# Review Quiz: Named Movements in the algorithmic-art Skill

These questions cover the algorithmic-art skill in Anthropic's anthropics/skills repository. The skill has Claude write an algorithmic philosophy, a computational aesthetic movement, and then express it in p5.js code.

**1. How long is a movement's name, and how long is its philosophy?**
The name is 1-2 words, and the philosophy is 4-6 paragraphs, concise but complete. The naming instruction offers "Organic Turbulence", "Quantum Harmonics" and "Emergent Stillness" as samples.

**2. Which example philosophy gives every particle a phase value?**
"Quantum Harmonics" does. Its particles are initialized on a grid, and each phase evolves through sine waves. Where particles are near, the phases interfere. Bright nodes come from constructive interference and voids from destructive interference.

**3. Which example constrains its randomness by golden ratios?**
"Recursive Whispers" does. L-systems or recursive subdivision generate branching, tree-like forms, each branch slightly randomized within that constraint, and the lines grow lighter in weight at every level of recursion.

**4. How does "Stochastic Crystallization" turn randomness into order?**
It uses randomized circle packing or Voronoi tessellation. Random points are the starting state, relaxation algorithms evolve them, and cells push apart until equilibrium. Its theme is "Random processes crystallizing into ordered structures."

**5. What three properties can set color in "Stochastic Crystallization"?**
Cell size, neighbor count or distance from center can set it.

**6. May a philosophy be a static image or a template?**
It may not. The skill requires the philosophy to guide the next version of Claude, which writes the code, toward expressing ideas algorithmically. Its stated principle is "Beauty lives in the process, not the final frame."